Crawling a large website, an accessibility-checking agent on the Claude API fetches one page's markup after another. Every fetched page stays in the conversation, so late steps cost far more than early ones.

Three options address bulky results that pile up across a long loop: server-side context editing, server-side compaction, or a client-side prune at natural boundaries, such as the end of a site section. None is worthwhile if the loop is short or if the agent still needs the cleared markup, for example to compare navigation menus across pages.

Edits have side effects. Every edit breaks the prompt cache from that point onward. A client-side edit of earlier turns also invalidates later thinking on models that run the preserved-thinking check, so the developer must gate a home-built prune on whether the model in use runs that check.